`.on("text", ...)` and `finalMessage()` are available on the stream object that `client.messages.stream()` returns in the Anthropic TypeScript SDK. The first registers an event handler that receives text from the Claude API as it arrives. The second relies on the helper's accumulation and, when awaited, yields the complete message.

```typescript
const client = new Anthropic();

const stream = client.messages
  .stream({
    model: "claude-opus-5-6",
    max_tokens: 1024,
    messages: [{ role: "user", content: "Say hello there!" }]
  })
  .on("text", (text) => {
    console.log(text);
  });

const message = await stream.finalMessage();
console.log(message);
```